**Q: Binder Gauntlet has a Route A and a Route B. I gather A is the one for a first attempt?**

That's right. Route A means running Claude Code with Anthropic's `binder-gauntlet` skill on a GPU machine you control. That machine can be a workstation, a cloud instance in your own tenant, or an interactive session on a cluster node. The guide's authors recommend it for the first run because they developed and tested the method on this setup. Their advice is to begin with one session, one GPU and a fixed time budget. Route B, which submits each GPU step as a batch job to a Kubernetes or Slurm cluster, is for scaling out later.